A science journalist has attached a dozen studies on ultra-processed food to a Claude conversation and received an inline literature map, with papers clustered by claim. One line between two camps catches her eye. She wants to know which studies are behind that disagreement without losing sight of the overall picture.

She can click it. Clicking any element in the map makes Claude expand that element: the map stays where it is, and the detail opens beneath it. For a tension line, which marks where camps disagree, the expansion can surface which papers are in it.

From there she can continue in words, for example by asking Claude to walk her through that tension, naming the specific claims one camp pushes back on and saying whether the other camp's papers engage with them or talk past them.